**The `rfq-to-quote` skill in Claude for Manufacturing**

Claude for Manufacturing is a plugin in the anthropics/claude-plugins-official GitHub repository. Its twelve skills cover plant work such as quoting make-to-order jobs, writing nonconformances and 8Ds, diagnosing breakdowns and reporting the morning numbers. The plugin is a reference implementation: it is not actively maintained or monitored, it does not accept contributions, and it is provided AS IS, without warranty.

One of the twelve skills, `rfq-to-quote`, carries an RFQ (a customer's request for a quote) through the whole process. It reads the inquiry and its drawings, checks them against what the plant can build, drafts questions back and returns a provisional bid/no-bid. It then pulls cost history, routings and closed-job actuals, builds an internal estimating model in Autodesk Fusion where that is connected, derives machine hours per operation with each hour's basis labelled, and drafts the quote with its cost basis shown.

The skill is the plugin's Chain 1 and has twelve steps: `customer-inquiry-intake` → `data-consolidate` → design step → `quote-build`. Steps 1 to 5 belong to `customer-inquiry-intake` and step 6 to `data-consolidate`, backflush check included. The skill runs the design step, step 7, itself. Steps 9 to 11 are `quote-build` with its `hours-ladder.md` reference, and they end in two delimited documents.

It is meant for requests such as "run the RFQ chain," "take this RFQ all the way to a quote," "quote this end to end," or "quote this from the drawing," and for anyone who names an inquiry and asks for the full workflow.

No connector is required. The skill reads Microsoft 365 and NetSuite or Infor M3 where connected, and uses the open Fusion desktop app, with its connector, for the design step and CAM hours. A pasted RFQ and file exports also run it, with every missing piece labelled.